**Q: I'm fairly new to MCP. My server has to remember something from one tool call so that a later call can use it. How do I do that on spec 2026-07-28?**

Use a handle. Revision 2026-07-28 of the Model Context Protocol (MCP) specification removed protocol-level sessions (SEP-2567), so you can't attach state to a session anymore. A server that needs state across calls creates, or mints, an explicit handle that refers to that state, and the handle is passed as an ordinary tool argument. For example, a server that builds up a report over several calls could mint a handle for the draft and have its later tools accept that handle as one of their arguments. The server, not the client, is the party that mints the handle.